**My Server-to-Server app connected to Zoom Whiteboard MCP and `tools/list` came back fine. That proves the whiteboard read tools will run too, doesn't it?**

No, discovery and execution are separate checks. The Zoom plugin, a partner-built Claude plugin in the anthropics/knowledge-work-plugins repository, states in its Whiteboard MCP reference that Server-to-Server (S2S) OAuth can reach the Whiteboard MCP gateway and complete protocol discovery through `tools/list`. It adds that Whiteboard read-tool execution must be validated separately for your app. A successful `tools/list` therefore shows that the gateway is reachable and discovery works. To learn whether reads work with your S2S app, call a tool such as `list_whiteboards` or `get_a_whiteboard` and check the result.